**Offboarding runbook: an engineer who ran Managed Agents leaves the team**

Scope: Claude Models on Google Cloud (Anthropic managed), the Anthropic-operated Claude API with access controlled by Google Cloud IAM. Managed Agents is available there through the platform's Google Cloud SDK client, which is in beta.

**Why removing the IAM role is not the whole job.** The platform checks access at the moment a session or deployment is created and does not check again while it runs. After the engineer's `roles/claude.user` grant is removed, a session that the engineer started keeps working. A deployment, which runs on a schedule, keeps firing as well.

**Steps**

1. Write down the sessions and deployments that the engineer created, and decide which ones should end.
2. For each running session to be ended, send a `user.interrupt` event by itself, with no other event alongside it.
3. Wait until the session is `idle`. At that point, archive or delete it.
4. For each deployment to be ended, pause or archive it. Scheduled runs do not re-check the creator's access, so the next run is not blocked by the revocation.
5. Revoke the engineer's role on the Google Cloud project.

**Which tool to use.** Prefer the API or the `ant` CLI wherever a task can be done either there or in the Claude Console. The Console is entered from the Google Cloud console, and `roles/claude.admin` is the one predefined role that can open it, so a teammate holding `roles/claude.user` cannot follow Console instructions. An offboarding script written for a first-party organization may also depend on the Admin API, most of which this platform does not offer, so check each such call before reusing the script.